AWS CloudTrail's **Event history**, opened in `us-east-2`, is the audit view for an Amazon S3 bucket that stores data for Enterprise Frontier Safeguards (EFS, beta) on Claude Platform. That region applies even when the bucket lives somewhere else. Look at the `AssumeRole` calls into the IAM roles that your setup created: each of them should come from the Anthropic AWS account that your setup file named. A call from any other caller is something to raise with your Anthropic account team.